**Why `limit=10` can yield more than ten organization members**

A developer who asks the Claude Admin API for ten members through the Python SDK may see the loop print many more. That is expected: the number controls how many members arrive per page, and the SDK's iterator requests the next page by itself.

```python
for user in client.beta.organization.users.list(limit=10):
    print(user.id, user.email, user.role)
```

In an organization of 35 people, this prints all 35, showing each member's `id`, `email` and `role`. The call behind it is `client.beta.organization.users.list`, present in SDK releases since August 26, 2026.